**What could a shell command in the sandbox read?**

Imagine the agent in a self-hosted Claude Managed Agents (beta) session runs a command that prints environment variables. Whatever was handed to the worker in that sandbox can show up in the output. If one of those values granted access to all sessions in the environment, the agent's commands could read it. Such a value exists, which is why the list of forwarded variables should be limited and should never include it. It is the environment key, `ANTHROPIC_ENVIRONMENT_KEY`, and its place is outside the sandbox.